**If I've understood this, I rotate an environment-variable secret by changing the value and bumping a version number, and the credential isn't re-created. Right?**

Right. In `auth.environment_variable` of the Anthropic Terraform provider's `anthropic_beta_vault_credential` resource, `secret_value_wo` is the sensitive, write-only secret that gets substituted into the agent's outbound requests, and responses never return it. Terraform doesn't store it, so it relies on `secret_value_wo_version` to know about a change. Any number works there; change it each time the secret changes, and the configured `secret_value_wo` is sent to the API in place. The version number itself is never sent to the API. Setting the write-only argument needs Terraform 1.11 or later.